Dot notation is how a Ruby tool reads what Claude sent, as in `input.a` for a field named `a`. On the way out, the result travels as a string, so an integer gets `.to_s` and a hash gets `JSON.generate({...})`. Both conventions apply to tools written for the beta tool runner in the Claude API's Ruby SDK, which executes tool calls automatically, and both happen inside the `call(input)` method of an `Anthropic::BaseTool` class.

```ruby
class MultiplyInput < Anthropic::BaseModel
  required :a, Integer, doc: "First factor"
  required :b, Integer, doc: "Second factor"
end

class Multiply < Anthropic::BaseTool
  doc "Multiply two numbers"
  input_schema MultiplyInput

  def call(input)
    (input.a * input.b).to_s
  end
end
```